An accounting software maker splits its internal Claude costs among teams by counting "questions asked", defined as messages with `role` `user`. One small team with many Slack automations gets an implausible share.

In a Compliance API remote session transcript (Claude Enterprise only), the `user` role does not establish that a person wrote the message. In Claude Tag, messages from other Claude sessions and other bots' Slack posts can reach a session outside a person's turn. Most come back as `user` messages with a `delivery` object, which says how each arrived and, where recorded, who sent it. The counter can set those aside.

The remainder is still not purely human. Without any `delivery` object, a `user` message can be a post that an app made through a person's Slack account, or Claude's answer from that person's own session. The metric is an estimate and should be labeled as one.